While drafting a Claude Code plugin command, a student named Kofi wants the user to choose exactly one option from a short list, with a line of explanation beside each choice. He needs to know how to structure that prompt.

The plugin-dev example command `create-settings-command.md`, in Anthropic's claude-plugins-official repository, shows the input it gives the AskUserQuestion tool. It is a JSON object with a `questions` array. Each question has `question`, `header`, `multiSelect` and `options`. Setting `multiSelect` to false makes the question single choice, and every entry in `options` carries a `label` and a `description`. The example's first question looks like this:

```json
{
  "questions": [
    {
      "question": "Enable plugin for this project?",
      "header": "Enable Plugin",
      "multiSelect": false,
      "options": [
        { "label": "Yes", "description": "Plugin will be active" },
        { "label": "No", "description": "Plugin will be disabled" }
      ]
    }
  ]
}
```